**Troubleshooting: an empty Claude response after moving between AWS platforms**

**Symptom.** A Messages API call returns HTTP 200, yet `content` is empty or the answer stops partway. No error handler fired.

**Check first.** Look at `stop_reason`. A safety classifier that declines a request produces a refusal, whose relevant fields look like this:

```json
{
  "model": "claude-opus-5-5",
  "content": [],
  "stop_reason": "refusal"
}
```

**Confirm the model is listed on your platform.** The AWS options differ.

On Amazon Bedrock (bedrock-runtime), the Messages API has classifier refusals for Claude Fable 5.2, Claude Fable 5.1 and Claude Fable 5; Claude Mythos 5.2 and Claude Mythos 5.1; Claude Opus 5.6, Claude Opus 5.5 and Claude Opus 5; Claude Sonnet 5.6 and Claude Sonnet 5.5; and Claude Haiku 5.5.

The separate Amazon Bedrock platform lacks four of those (Claude Fable 5.2, Claude Mythos 5.2, Claude Opus 5.6 and Claude Sonnet 5.6) and adds Claude Mythos 5, which bedrock-runtime does not list.

Claude Platform on AWS covers the bedrock-runtime set minus its two Claude Mythos models. That leaves nine in the Messages API: Claude Fable 5.2, 5.1 and 5, Claude Opus 5.6, 5.5 and 5, Claude Sonnet 5.6 and 5.5, and Claude Haiku 5.5. Managed Agents there has classifier refusals in beta for the identical nine.

**Fix.** Detect the refusal in code and send the request to another model. Each model has its own safeguards, so a different one can usually answer, though it might be less capable.